**Q: If I don't specify anything, which model does the claude-code-security-review action use, and how long can the analysis run?**

The default model is Opus 5.6, whose model name is `claude-opus-5-6`, and the default timeout is 20 minutes. Both come from optional inputs of the GitHub Action. `claude-model` takes the Claude model name to use, and `claudecode-timeout` takes the timeout for the Claude Code analysis, expressed in minutes. Written out explicitly, the defaults look like this:

```yaml
      - uses: anthropics/claude-code-security-review@main
        with:
          claude-api-key: ${{ secrets.CLAUDE_API_KEY }}
          claude-model: claude-opus-5-6
          claudecode-timeout: 20
```

Change either value in the `with` block to pick another Claude model or a different time limit.